**Opting a TypeScript Agent SDK session in to fast mode**

To request fast mode in a TypeScript Agent SDK session, supply `fastMode: true`, either inside the `settings` option or by way of `applyFlagSettings()`. The opt-in is one of several checks that can block fast mode. When it is the check that blocked the session, Claude Code v2.1.219 or later says so on `SDKResultMessage` by reporting `fast_mode_disabled_reason: "sdk_opt_in_required"`.